A Zoom request can fit REST automation and MCP tooling about equally well. In that case a single question comes before any execution: "Do you want deterministic REST API automation, AI-agent MCP tooling, or a hybrid of both?" Choosing the hybrid selects `zoom-rest-api + zoom-mcp`, choosing MCP selects `zoom-mcp`, and choosing REST selects `zoom-rest-api`. The instruction to ask it is given to Claude by `zoom-general`, the classifier and chaining skill in the partner-built Zoom plugin.